**Which environment variable sets the Bedrock region for C# and Ruby containers?**

*Neither of our services passes a region in code. What should the deployment define?*

Define `AWS_REGION`. Two Anthropic SDK clients for Claude on Amazon Bedrock (`bedrock-runtime`) resolve their region from that variable: the C# `AnthropicBedrockClient` built from `AnthropicBedrockCredentialsHelper.FromEnv()`, and the Ruby `Anthropic::BedrockClient.new` called without arguments.

```bash
export AWS_REGION=us-west-2
```

The value matters when the model ID has a regional (CRIS) prefix, because the request must reach a region that the prefix covers. For `us.anthropic.claude-opus-4-6-v1`, a region such as `us-west-2` fits. Ruby code can also state the region directly with `Anthropic::BedrockClient.new(aws_region: "us-west-2")`.